In "Claude for nonprofits in action: AI policy", a Claude Academy tutorial, the steps happen in a set order. A development associate first asks Claude about using donor information. Claude then checks her organization's own AI use policy and tells her what it says. After hearing that, she connects her tools and shares the donor list with Claude.